An engineer connecting a bakery chain's inventory server to Claude Enterprise is laying out folders on a Linux host. He needs one for the stack's certificate, key and token files, and his habit is a plain `mkdir` under his own login.

The Docker Compose reference deployment for MCP tunnels creates that folder, named `data`, with a specific owner and mode. From the deployment directory, the command is:

```bash
sudo install -d -m 0700 -o 65532 -g 65532 data
```

The owner and group are both `65532`, which matches the `user: "65532:65532"` setting that all three services in the Compose file run with. The mode is `0700`. The `setup` service mounts the folder as `./data:/data`, while `mcp-proxy` and `tunnel-client` mount individual files from it, such as `tls.crt`, `tls.key` and `connect-token`. The command needs `sudo`, which the deploying user must have.